The default compaction point for a Haiku 5.5 session in Claude Code is near 400K tokens, although it can come later in some cases. That point is governed by the auto-compact window, which is how full the context window may get before the conversation is compacted. Giving Haiku 5.5 a smaller auto-compact window makes Claude Code compact sooner. With Haiku 5.5 as the current model, one way to do it is:

```text
/autocompact 200k
```